# Review comments on a draft visibility brief for Claude Enterprise

A visibility brief hands the risk lead a recommendation on three pieces: conversation content (the Compliance API), operational telemetry (OpenTelemetry export) and retention (how long content is kept before deletion). Four lines from a draft follow, with comments.

> "Compliance API: on. Reviewer to be decided after launch."

Each of the three pieces needs the existing company process it plugs into and the name of that process's owner. If no process exists for one of them, flag it now, before rollout. Building a review from nothing takes the longest, and a record that no one reviews is not a control.

> "Retention: the rollout team will pick a number."

The setting covers the entire organization. Recommend a window that matches the company's current data-governance policy for this class of content, cite that policy, and get approval from its owner before the number is set.

> "All three settings can be tuned later."

That holds for two of them. The Compliance API and OpenTelemetry are toggles and destinations that can change whenever needed. The retention setting also moves freely, but whatever it deletes is gone for good, so the brief should mark it as the decision that is hard to walk back.

> "Unwanted content will age out under retention."

Aging out happens after Claude has already received the content. Bring inference hooks to the conversation with the policy owner as a proposal. With them, each prompt from Claude chat, Cowork and Claude Code is first sent to a server run by the security team or their vendor, which allows or denies it before Claude answers.